Sanjay has been pasting AWS CLI commands into a scratch script to stand up a private Claude Code sign-in endpoint backed by Amazon Bedrock. A packaged version of that work exists. The companion bundle at `examples/gateway/aws` in the `anthropics/claude-code` GitHub repository holds the AWS example for Claude apps gateway as code:

- `setup.sh` scripts the provisioning steps for the ECS Fargate track.
- `gateway.yaml.example` is the configuration template.
- `Dockerfile` builds the runtime image.
- `terraform/` provisions the same ECS Fargate scope declaratively.

The bundle is a working example for customer-managed infrastructure rather than a supported production deployment, so Sanjay reviews it and adapts it to his own environment before relying on it.